Lena manages a restaurant and has only ever received financial advice as paragraphs of text. She wants something she can work with: odds, a way to try alternatives, and a list of what to do next.

Claude Opus 5.5 delivers that from her uploaded financial documents. It produces three things: a working financial model showing probability distributions across a range of modeled scenarios, an interactive scenario explorer for testing changes, and a clear action plan.

Lena should understand what the analysis is built on. It uses the inputs she gave and general financial principles, and it does not take in her full financial picture, tax situation or personal circumstances the way a licensed advisor would. Before changing her plan, she should review the strategies with a fee-only financial planner or a CPA.